# Incident review: the rotation job that hit `404`

**Background.** A Claude Tag Bundle holds credentials that let Claude call outside services from Slack. Our nightly Python job rotates a `bearer` credential (an API key sent in an HTTP header) for the billing service through the Claude Tag API, which is in beta and open to Claude Enterprise organizations only.

**What happened.** The job had the credential ID written into its configuration, and one night that ID returned `404`. That afternoon, an admin had pasted a fresh secret into the credential in claude.ai.

**Cause.** The two ways of changing a secret treat the ID differently. An update through the API leaves the ID as it was, which is why earlier runs worked. When a person replaces the secret in claude.ai, the credential receives a new ID and the old one stops resolving.

**Recovery.** We listed the Bundle's credentials, found the new ID, and reran the rotation:

```python
import os
import anthropic

client = anthropic.Anthropic()
secret = os.environ["NEW_BILLING_API_KEY"]

credential = client.beta.organization.claude_tag.bundles.credentials.update(
    "apc_...",
    bundle_id="capp_...",
    auth={
        "type": "bearer",
        "headers": [{"name": "Authorization", "value": f"Bearer {secret}"}],
    },
)
```

The credential ID goes first as a positional argument, and the Bundle ID goes in `bundle_id`.

**Follow-up actions.**

1. On `404`, the job lists the Bundle's credentials and reports the candidates to the owner.
2. The incident showed that other people edit this credential. The job now reads it before each rotation and compares its hosts and settings, including any token endpoint, with what we expect, because they will apply to the new secret.
3. Revocation of the old key at the billing service is delayed by a few minutes. Claude Tag picks up the new secret within about a minute, and work already in progress switches too.